`allowNestedModelAccessUnderForceLogin` can be paired with `forceLoginOrgUUID` in `managed-settings.json` on a self-hosted Claude Code runner host (v2.1.327 or later):

```json
{
  "forceLoginOrgUUID": "xxxxxxxx-xxxx-xxxx-xxxx-xxxxxxxxxxxx",
  "allowNestedModelAccessUnderForceLogin": true
}
```

The first key restricts login to one organization. The second lets `claude -p` commands in the runner's sessions use `--nested-model-access` on that host. Deploy this file to runner hosts only: any program on the machine can pose as the runner, so the forced login is no longer a security boundary.